**Why declared relevance produces no suggestions yet**

A marketplace operator has published `relevance` blocks, which describe when Claude Code should suggest each plugin, but nobody working in the terminal sees a suggestion. Declaring relevance in `marketplace.json` is only the operator's half of the setup. The other half belongs to an administrator, who must allowlist the marketplace in managed settings by adding its name to `pluginSuggestionMarketplaces`. Unless it's the official Anthropic marketplace, the administrator declares the marketplace's source there too.